**Searching airlines, booking sites and agencies from one request**

Every airline in the world, including low-cost carriers, plus the major booking sites and travel agencies: that is the search coverage claimed for a single flight request phrased in ordinary language to Claude. The claim comes from LetsFG, whose plugin in the Claude marketplace runs the search once the traveller has told Claude, in plain words, what flight is wanted.